To find out which organizations exist under a parent organization, a client of the Claude Compliance API sends a GET request to the top-level organizations path:

```
GET /v1/compliance/organizations
```

Information about an organization comes back in an object whose type is named `OrganizationListResponse`. Anthropic's API reference titles this operation "List organizations".